# Worked example: sorting a design request with the system-design skill

An engineer who has Anthropic's Engineering plugin (from the `anthropics/knowledge-work-plugins` repository) types: "how should we architect an order-tracking service?" The opening words match a trigger phrase of the plugin's `system-design` skill. The other listed phrases are "design a system for", "system design for" and "what's the right architecture for", and the skill is also meant for users who need help with API design, data modeling or service boundaries.

Suppose the engineer adds these illustrative notes:

- Customers look up the status of an order.
- Lookups have to return quickly.
- The team has four people and an eight-week timeline.

**Requirements Gathering**, the skill's first step, has a place for each note. Looking up an order is a functional requirement, meaning what the system does. Quick lookups concern latency, which is a non-functional requirement alongside scale, availability and cost. The four people and eight weeks are constraints, a group made up of team size, timeline and existing tech stack. The notes say nothing on scale, availability, cost or the existing stack, so those items are still open.

**High-Level Design**, the second step, calls for a component diagram of the service, the data flow through it, its API contracts and its storage choices.

**Scale and Reliability**, the fourth step, turns to how the service holds up. It covers load estimation, horizontal versus vertical scaling, failover and redundancy, and monitoring and alerting. For the order-tracking service, load estimation would concern the volume of status lookups.